A developer building a support chatbot notices that some customer questions are trivial, such as store opening hours, while others need careful multi-step thought. She wonders whether she has any say over how hard the model thinks on each one.

The Code with Claude session "The Thinking Lever" is built around that question. According to the session's description, adaptive thinking and effort controls give developers a new decision to make: how much Claude should reason for a given task. The description frames the choice per task, so the amount of reasoning is something she weighs separately for the simple question and for the hard one. The two features it names as the origin of this decision are adaptive thinking and effort controls.